**Q: I removed a plugin from a Claude Tag Bundle by mistake, and now the API won't accept the same ID. Why would it refuse something that was there a minute ago?**

Having been on the Bundle before doesn't qualify a plugin to be added again. The Claude Tag API (beta, Claude Enterprise organizations only) refuses any plugin that doesn't meet the conditions for adding plugins to a Bundle, and some removed plugins can't be put back through the API. A plugin that's limited to a group of members is one such case. Organizations with restricted changes might be unable to add any removed plugin back.

For future updates, treat removal as hard to reverse. An update drops every ID you leave out, so check the list before sending it.